**Where does the `audience` value in my rule come from?**

*Is it something AWS assigns to my account? Setting up Claude API federation with STS tokens and staring at this field.*

AWS doesn't assign it; your workload supplies it. When the code calls STS `GetWebIdentityToken`, it passes an audience, and the `audience` in the Claude federation rule's `match` object is matched against that value. The example rule for AWS uses `"audience": "https://api.anthropic.com"`, and the workload requests the same string. In Python with boto3:

```python
import boto3

sts = boto3.client("sts", region_name="us-east-1")
resp = sts.get_web_identity_token(
    Audience=["https://api.anthropic.com"],
    SigningAlgorithm="RS256",
    DurationSeconds=300,
)
```

The region is pinned because `GetWebIdentityToken` exists only on regional STS endpoints.